Reviewing a colleague's pull request, Hana finds a setting on an MCP (Model Context Protocol) sampling request meant to limit the model to one tool call per turn. The colleague copied `disable_parallel_tool_use` from an early draft of the proposal.

She flags it. Proposal SEP-1577 (created 2025-09-30), which added tools to `sampling/createMessage`, removed that flag from `ToolChoice` in a Nov 10 update:

```typescript
interface ToolChoice {
  mode?: "auto" | "required" | "none";
  // disable_parallel_tool_use?: boolean; // removed
}
```

The reason was the Gemini API, which then had no way to disable parallel tool calls. Keeping the flag would have produced unexpected multiple tool calls, or failures and costly retries until a single call was emitted. The flag was to return once Gemini supported it. Hana asks for a loop that handles several calls, and checks the current MCP specification, since SEP-1577 is a historical record.